A logistics software vendor has sent harmless test requests to Claude for its first freight customer and received normal replies. The on-call engineer is unsure whether those replies alone mean that live shipment traffic can start.

For Enterprise Frontier Safeguards (EFS) on Claude Platform, when the platform holds the bucket, the sign of success is in storage. The setup works when new objects appear under `slab/` or `safeguards-data/slab/` in the platform's bucket. After the first new object shows up, the engineer waits 10 minutes before sending real traffic.

If no objects appear, there are checks to follow for an Amazon S3 bucket and for a Cloud Storage bucket, and the engineer uses the one matching the vendor's storage. The test requests must have carried the customer's user profile ID and gone through the workspace with EFS on.